**Who founded Steno?**

Steno, the legal support services company behind the Transcript Genius platform, was founded by Dan Anderson, Greg Hong and Dylan Ruga. Anthropic's case study identifies Anderson as Co-Founder and Chief Technology Officer, Hong as Co-Founder, and Ruga as President and Chief Legal Officer. Steno already offered law firms centralized storage for all of their Steno transcripts, and the three founders saw an opportunity to go much further than storage by using generative AI. Steno chose Claude 3 Opus to drive Transcript Genius, its AI-powered transcript analysis platform.